PR Steward, the Claude agent that works on GitHub pull requests, takes instructions from more than its own repository file, `.claude/skills/steward/SKILL.md`. It also reads files at the repository's root such as these:

- `CLAUDE.md`
- `.claude/CLAUDE.md`
- `.claude/rules/`
- `AGENTS.md`

PR Steward reads these from the repository's default branch, so the versions merged there are the ones it sees.